**Creating an action URL for a user profile in Rust**

To obtain a `UserProfileActionUrl` for a given user profile, a program posts to `/v1/user_profiles/{user_profile_id}/action_urls`. With the Anthropic Rust SDK, that means filling in an `ActionUrlCreateParams` struct and awaiting `create` on the nested accessor `client.user_profiles().action_urls()`. It differs from `client.user_profiles().create`, which takes `UserProfileCreateParams` and returns a `UserProfile`.

```rust
// action_params: ActionUrlCreateParams
client.user_profiles().action_urls().create(action_params).await
```